Where the file lands, how claims are sourced, what structure appears, how fresh the data is and whether anything is unfinished are all things a Claude Managed Agents run can be graded on. For a competitor-pricing report, that means a single `report.md` in /mnt/session/outputs/, a source URL for every claim, a summary table with one row per competitor, prices current as of the run date with each row saying where it was read from, and no placeholder text, TODOs or empty sections. Written as a list, these make a starter rubric for `user.define_outcome`, to be tuned for your own deliverable.